**Q: My slash menu in Claude Code shows `/rooms:book_team_meeting (MCP)`. Where does "rooms" come from? It isn't in my function name.**

That entry is how Claude Code's `/` command list displays a prompt, a saved message offered by an MCP server. It has two names in it. The part before the colon, `rooms`, is the name the MCP server was given when it was connected to Claude Code. The part after the colon, `book_team_meeting`, is the prompt's own name, which the MCP Python SDK takes from the function decorated with `@mcp.prompt()`.

So `rooms` comes from how the server was connected to Claude Code rather than from the prompt function.